**Seven components, one memory plugin**

Storing, searching, deleting and reporting on memory in Claude Code is split across seven pieces in one marketplace plugin. Storage goes to `cognee-remember` and removal to `cognee-forget`. Searching is handled by `cognee-search` and `cognee-recall`, repository indexing by `cognee-code`, and session reports by `cognee-digest` and `cognee-standup`. All seven ship as part of Cognee Memory, the Cognee knowledge graph plugin.